Elena, a cloud engineer, wants a helper that returns something she can paste straight into a file, but she keeps deleting introductions and closing remarks by hand. Before improving her prompt, she needs to state precisely what a good answer looks like.

The prompt evaluation example in the Claude Academy course "Claude with Google Cloud's Vertex AI" sets a goal she can borrow. The prompt under test helps users write three kinds of output for AWS use cases:

- Python code
- JSON configuration files
- Regular expressions

Its key requirement is clean output: when a user asks for help with a task, the reply comes in one of those three formats, with no extra explanations, headers or footers. Elena can adopt that requirement as the target her Claude prompt is evaluated against.